Anthropic Interviewer, the research survey tool on consumer products such as Claude Free, Pro, and Max, has data handling terms that depend on the date a session was completed. One Anthropic Privacy Center article explains how responses are collected and used for sessions completed on or after September 29, 2026. Sessions completed at any other time are described in a different article.